A dermatology referral service has a backlog of letters to summarize with the Claude API. The developer's script starts the job the moment the company's legal representative posts "agreement accepted" in team chat.

That trigger is too early. The representative is enabling HIPAA readiness, the Claude API arrangement for protected health information (PHI), by accepting the Business Associate Agreement (BAA) in the Claude Console. Acceptance is not the last step of setup. HIPAA readiness controls can take up to an hour to apply to the organization after the agreement is accepted.

The developer should hold the backlog for that hour instead of firing on the chat message. A test call won't shorten the wait, since a request that succeeds isn't proof of coverage. The hour can be spent checking the signed BAA to confirm that each feature the script uses is covered.